The new member approval setting in a Claude Team or Enterprise organization determines what happens after a member submits an invite for a teammate. It has two values. "Approve one-by-one," the default, routes the request to an admin for review, and the teammate receives the invite only after the admin approves. "Approve automatically" sends the invite right away, and the invitee can join immediately.